Each grade level at an online maths academy has its own project, and each loads its cloud session history without trouble. A new "whole school" view that asks for all of them in one call is rejected for holding too many sessions.

Claude's Compliance API limits the `project_ids[]` filter on `GET /v1/compliance/apps/sessions/remote`, the list of remote sessions (those that run in the cloud). The count is taken across all named projects combined, and more than 5,000 sessions yields a 400 `invalid_request_error` beginning `The projects in project_ids[] have too many sessions to list by project.`

The academy can send fewer projects per request. Splitting cannot help once a request names just one project, and the message's second sentence then starts with `List without project_ids[]`. In that case, drop the filter and match on each session's `claude_project_id`; the unfiltered list leaves out some sessions.